Two teams at an auto-parts retailer run catalog-checking agents on Playwright, one in Python and one in TypeScript. Both want pages stopped from fetching anything from unapproved hosts.

Each team's driver, the class that operates the browser for the browser toolset (beta in both SDKs), can register a route on the Playwright browser context. The route calls `is_allowed` (TypeScript: `isAllowed`), the team's own URL check that its URL policy also uses for `navigate`.

In Python, register the method with `context.route("**/*", self._guard)`:

```python
class MyBrowser(BetaAbstractBrowserToolset20260801):
    ...

    def _guard(self, route):
        if not is_allowed(route.request.url):
            return route.abort("blockedbyclient")
        route.continue_()
```

In TypeScript, inside the driver class:

```typescript
await context.route("**/*", (route) =>
  isAllowed(route.request().url()) ? route.continue() : route.abort("blockedbyclient")
);
```

A refused request is aborted with `"blockedbyclient"`, and an allowed one continues. The hook doesn't see WebSocket handshakes, service-worker requests, or redirect hops, so service workers should be blocked and the other two need a hook that sees them.